**Our job queue already re-runs failed tasks, and I'm worried about doubling up. How often does the Anthropic PHP SDK try a request by itself, and can I stop it?**

Out of the box, the Anthropic PHP SDK makes up to three attempts per request: the original try and two retries when the error is a retryable one. The `maxRetries` request option controls this. Setting it to `0` on the client disables automatic retries, which leaves your queue in charge. A single call can still ask for more by passing its own value.

```php
use Anthropic\Messages\Model;
use Anthropic\RequestOptions;

$client = new Client(requestOptions: RequestOptions::with(maxRetries: 0));

$result = $client->messages->create(
    maxTokens: 1024,
    messages: [['role' => 'user', 'content' => 'Draft a product blurb']],
    model: Model::CLAUDE_OPUS_5_6,
    requestOptions: RequestOptions::with(maxRetries: 5),
);
```